Devon, a freelance developer, logs the position at which the right passage appears for each test question and now has a spreadsheet column of ranks with no way to summarize it.

The Claude Cookbook's retrieval augmented generation (RAG) guide summarizes such ranks as Mean Reciprocal Rank (MRR): (1/|Q|) × the sum of 1/rank_i over all queries. Here |Q| is the number of queries and rank_i is the position of the first relevant item for query i. Three queries with first hits at positions 1, 2 and 3 give (1 + 1/2 + 1/3) / 3, about 0.61. Only the first correct result of each query counts, so later correct chunks leave the score unchanged.

The guide's Python function scores one query and returns 0 when nothing correct was retrieved; the scores are then averaged:

```python
def calculate_mrr(retrieved_links: list[str], correct_links: set[str]) -> float:
    for i, link in enumerate(retrieved_links, 1):
        if link in correct_links:
            return 1 / i
    return 0
```